**Q: What stages does a response template go through in Anthropic's legal plugin, from first draft to the end?**

Seven stages make up the template lifecycle in the legal-response skill (`/legal-response`) of Anthropic's Legal Productivity Plugin. Creation is drafting the template from best practices and team input. Review is the legal team's review and approval of the content. Publication adds the template to the template library with metadata. Use means generating responses with it. Feedback tracks when the template is modified during use, and update revises it when laws, policies or best practices change. Retirement, the last stage, archives templates that are no longer applicable. In that order, legal team approval comes before a template is published or used.